An evaluation engineer launches a 900-question web-research benchmark against Claude and finds that a few questions scored zero because the API was briefly overloaded partway through. The model never got to answer them, yet they drag down the average.

The setting to change is `max_retries` on the Anthropic Python SDK client. The SDK retries connection errors and 408, 409, 429 and ≥500 responses on its own, but its default is 2 retries. For a full benchmark run, the Claude Cookbook's agentic search harness for the Messages API raises it to 20, so that a brief overload mid-run doesn't score a question as zero:

```python
client = anthropic.Anthropic(
    max_retries=20,
    timeout=anthropic.Timeout(5.0, read=3600.0, write=600.0, pool=600.0),
)
```

The same client sets a 60-minute read timeout, since a streamed call with server-side tools can run for many minutes before the first token arrives.